Polished folders, a neat config file and a tidy summary table make the test setup for a furniture-assembly help bot look finished. Then the product owner opens it. The questions are all about bookshelves, while customers of this Claude-powered bot mostly struggle with bed frames, and answers earn points for being long.

The structure was never the important part. For an eval of a Claude app, which combines example inputs, a runner and grading, the exact shape matters much less than two judgments by its owner: that the inputs are the cases they care about, and that the grades measure the right thing. This setup fails both.

The claude-api skill's `/claude-api build-eval` command is organized around those judgments. It proposes inputs and a grading method, pauses for the owner's clear yes on each, and lets the runner be a Python script, a CLI or a pytest suite.